A 400 error after switching a Claude API request to Claude Fable 5 or Claude Mythos 5 can come from a manual extended thinking budget or from assistant prefill, since these models support neither. A manual budget has the form `thinking: {type: "enabled", budget_tokens: N}`. Requests also cannot switch thinking off, as `thinking: {"type": "disabled"}` is unsupported. The single thinking mode that both models offer is adaptive thinking.